**Keeping configuration when a Claude Code session goes to the background**

Backgrounded workers in Claude Code stopped hard-failing on overload and moved to their fallback model from 2.1.143 (May 15, 2026), because `--fallback-model` survived both `/bg` and `←`-detach. MCP servers and settings lasted across respawn from the same version, with `--mcp-config`, `--settings`, `--add-dir`, `--plugin-dir` and `--strict-mcp-config` carried over by `/bg`. Directories added during a session with `/add-dir` followed on May 19, 2026, when 2.1.144 had `/bg` and `←`-detach keep them.